Because the computer use tool on Claude Platform works on an entire desktop, it subsumes most other tools. Screenshots go to Claude, mouse and keyboard actions come back, and any application that a person can operate is within reach. The price is speed: it is the slowest option, since Claude typically needs a fresh screenshot after each batch of actions. When a narrower tool covers the use case, that tool should be preferred, leaving computer use for cases where nothing else fits.